**Triage checklist for `model_request_failed_error`?**

*First time seeing this on my stream. I turned on async tools last week, so is it an async tools error? What do I look at?*

The type alone doesn't tell you. On a session's stream in Claude Managed Agents (beta, header `managed-agents-2026-04-01`), other failed model requests use `model_request_failed_error` too. Having async tools on adds two causes to check:

- The Messages API refuses async tools for the thread's model or for your organization. Interrupt the agent to end its open scripts, then create a new session without async tools or, if the model is the cause, with a supported model.
- The workspace doesn't allow the session's inference geography. Allow it again and send a message. The error's message won't name the geography.